Admins on Claude's Team or Enterprise plan can provision connector access centrally for their members. If they route sign-in through their identity provider, they are using a generally available option, IdP-managed auth. If they have Claude itself sign members in to the connector, they are using a beta option, Claude-issued auth. Both options belong to the feature named Enterprise-managed auth.